The model selector in Claude's voice mode lets you change models in the middle of a spoken conversation. Voice mode is the feature of the Claude apps in which you talk to Claude and hear it reply. Tap or click the selector and pick a model such as Sonnet, Opus or Haiku; you choose the model without picking a specific generation of it. The models on offer follow your plan. One exception applies: Claude Fable is not currently available in voice mode.